`statement-reader` is one of three isolation tiers in the Statement Auditor managed-agent template, which Anthropic publishes in the anthropics/financial-services repository to audit LP (limited partner) statements. It is the only tier that touches untrusted documents, meaning the generated statements under audit. Its tools are `Read` and `Grep` only, and it has no connectors. The other two tiers, `reconciler` / Orchestrator and `flagger`, do not touch those documents.